**Q: If a Claude conversation with thinking gets replayed on a different platform, say moved from the Claude API to Amazon Bedrock, will I be paying for old thinking blocks that the new model can't even use?**

You won't. A thinking block, which holds a summary of Claude's earlier reasoning, can travel with the conversation to another Claude model or another platform. Include each block exactly as you received it, with no edits. When the receiving model can't read a particular block, the API drops that block and leaves it off your bill. There is therefore no cost reason to filter the blocks yourself before the move. A dropped block's reasoning is not available to the receiving model, though.